**Q: On Amazon Bedrock, Claude Code seems to pick the cross-region inference profile from my AWS region. I'd like it to try the global one first. Possible?**

Yes, in Claude Code v2.1.224 or later. Set `ANTHROPIC_BEDROCK_REGION_PREFIX` to the cross-region inference profile prefix you prefer, and Claude Code tries that prefix first instead of the one it derives from the AWS region. The accepted values are `us`, `eu`, `apac`, `jp`, `au`, and `global`.

```bash
export ANTHROPIC_BEDROCK_REGION_PREFIX="global"
claude
```

Two conditions apply. The variable is ignored in AWS GovCloud regions, so it changes nothing there. It also requires v2.1.224 or newer, so update Claude Code first if you run an earlier version.